Three Jamf employees have AI ideas on the same morning. A recruiter wants help drafting job descriptions, a marketer wants to set up a reusable routine for her team, and a software engineer wants AI embedded in a workflow through code. Each wonders what sign-off is needed.

Jamf's "One Framework, Three Roads" governance model, described in Anthropic's case study, answers by complexity. The Express lane covers approved tools like Claude Enterprise and requires no special approval, so the recruiter picks up the tool and goes. The Toll Road handles configured use cases, such as custom Skills and MCP connectors, which need documentation and department-level review; a custom Skill from the marketer would travel this road. The Off-Road path covers fully custom API implementations, so the engineer needs architecture and security sign-off.